# Decision guide: API key or sign-in for Amplitude in Claude Tag

Claude Tag can authenticate to Amplitude in two ways. Both appear under **How Claude authenticates** after you select **Amplitude** in the **Add a connector** dialog: **Paste an API key**, which is preselected and takes a project API key plus a secret key, and **Sign in to Amplitude as Claude**. Three questions settle the choice before you click **Continue to Amplitude** to open the connect form.

**Where do you sign in to Amplitude?** If the address is `app.eu.amplitude.com` rather than `app.amplitude.com`, Amplitude hosts your organization's data in its EU data center. Use the API key route. The sign-in option connects to `https://mcp.amplitude.com/mcp`, the MCP server for the US data center.

**Should Claude only read?** Pick the API key route when Claude should be limited to read requests. The limit is not automatic: an admin restricts the credential to `GET` requests during setup.

**Should Claude build or change content?** Pick Amplitude sign-in for work such as creating a chart or updating a dashboard. Amplitude's hosted MCP tools can read, create and edit content, and they cover charts, dashboards, cohorts and experiments. Sign in as a dedicated Amplitude user created for the connector and not with your own account, because Claude takes on that user's roles and project access.

The routes also differ in reach. Keys belong to a single Amplitude project, so one API key credential reaches one project's data, and several projects require a key pair and a credential for each. The connector sends the pair with HTTP Basic authentication, using the API key as the username and the secret key as the password. With sign-in, reach follows the project access of the dedicated user.